**Token counting applied to a specific PDF**

Token counting, a Claude API feature, can estimate what a particular PDF will cost. General figures give only a range and a ceiling: typically 1,500–3,000 text tokens per page, and at most 1,568 visual tokens per page image. Token counting works from the developer's own document, whose total depends on its extracted text and its number of pages.